`.mcp.json` is the file in the finance plugin of Anthropic's knowledge-work-plugins GitHub repository that pre-configures specific MCP servers. These servers are the connectors set up in advance for tool categories such as data warehouse or chat. The pre-configured choices are not exclusive: the plugin's CONNECTORS.md states that any MCP server in that category works. For chat, for instance, Slack is the included server, yet a different MCP server from the chat category can serve the same role.